`BetaManagedAgentsVault` is the object that represents a vault in Claude Managed Agents, a beta part of the Claude API. A vault stores credentials so that agents can use them during sessions. The object is what a caller receives from the Retrieve a Vault endpoint, `GET /v1/vaults/{vault_id}`, whose example requests carry the beta header `anthropic-beta: managed-agents-2026-04-01`.